An IT administrator at a community college hears that the meeting window on the advising portal no longer lets anyone in. The logs show `3710`, and a colleague's test environment shows `3704`. She needs to know whether these are the same problem.

They are different, according to the error-code reference for the Zoom Meeting SDK for Web in the Zoom plugin, a Claude plugin in Anthropic's knowledge-work-plugins repository. Both are authentication errors about the app's SDK Key.

Code `3704`, API_KEY_INVALID, means the SDK Key/Client ID is invalid. The solution is to verify the SDK credentials in Marketplace.

Code `3710`, API_KEY_DISABLED, means the SDK Key is deactivated. Here the fix is to re-enable it in Marketplace or to create a new app.

For the portal she needs the key re-enabled or a new app, while her colleague should check his credentials in Marketplace.